**Questions and answers about Claude at Gamma**

*What did Gamma gain from using Claude?*
Anthropic's customer story reports that Claude helped Gamma, an AI-powered presentation platform, lower its costs while user satisfaction rose by 30% and free-to-paid conversions rose by 20%.

*Did the lower cost come at the expense of quality?*
Co-founder Jon Noronha said it did not. "In our evaluations, Claude 3 Haiku exceeded our previous LLM on output quality, in spite of being significantly more cost-effective for our business," he said, where LLM stands for large language model. He had expected only similar quality for less money.

*What did Gamma's users notice?*
In Gamma's test of Claude 3 Haiku, users responded particularly well to voice and tone. They appreciated a more neutral tone and the ability to adapt to different audiences. According to Noronha, people had been frustrated that presentations all sounded alike, and the previous LLM's tone was "very salesy."

*Did Gamma train or fine-tune its own models?*
Noronha described a different emphasis: "We've been able to focus more on productizing the experience versus training our own models or even fine-tuning them, because there's already so much we can do."

*How did this affect hiring?*
Gamma considers itself an AI-native company, but at the time of the customer story it no longer felt sharp pressure to aggressively hire AI specialists. Noronha counted not having to build a huge AI team as one benefit of models like Claude being so good.